Forty "opens" of one chat in an afternoon looked like a bug to the developer of a newsroom's internal stats page, especially since the reporter swore she had glanced at it twice.

The number is plausible once the event is read correctly. In the Compliance API Activity Feed, a `claude_*_viewed` activity, such as `claude_chat_viewed`, `claude_file_viewed` or `claude_project_viewed`, is recorded each time a Claude app loads that content from Anthropic's servers. Repeated loads are not deduplicated, and a load does not mean that a person looked.

The error runs both ways. The web, desktop and mobile apps load at different moments, sometimes in the background, which adds entries. They can also display a cached copy without loading it, which adds none. Counts vary by platform and correspond neither to messages sent nor to screens viewed, so the page should label the figure "app loads".